**I assumed a Claude Tag allow entry just opens the door and passes traffic along untouched. True?**

Not quite. Agent Proxy, which applies domain entries, decrypts requests to the hosts that an allow entry names. Decryption breaks client certificates and certificate pinning, so a tool that depends on either can fail after the entry is added, even though it worked earlier.

Headers can change too. For some Anthropic and GitHub hosts, `ghcr.io` being one, Agent Proxy removes an `Authorization` header that Claude set itself. Before allowing a host, check whether the tools that call it present a client certificate, pin the server's certificate, or rely on such a header. You add entries with the Claude Tag API, which is in beta and available to Claude Enterprise organizations only.